Single sign-on, device pairing and email link are among the ways a Claude for Government session can be established, and the **Sessions** tab in the web portal shows which way applies to each sign-in. Single sign-on means the user authenticated through the agency's identity provider. Device pairing means a sign-in from a Claude application was approved in a browser, which links that application to the account. Email link means a one-time link was sent to the user's inbox and followed; only Primary Owners and tenant administrators can sign in that way.